At a public aquarium, an assistant already starts harmless jobs, such as compiling the weekly feeding report, the instant the agent asks. Now the facilities team wants a tool that drains a tank, and it must not run before someone approves.

The existing client can't simply be reused. In Claude Managed Agents (beta, `managed-agents-2026-04-01`), a custom tool created through the API defaults to the `always_allow` permission. That default is why this Python branch is acceptable for the report:

```python
case "agent.custom_tool_use" if event.name == "compile_report":
    threading.Thread(target=compile_report, args=(event.id, event.input)).start()
```

The branch executes the tool as soon as the call's event arrives and never looks at the call's permission outcome. A client written this way should be used only with tools on `always_allow`. For the drain tool, which needs approval, the client has to check the permission outcome.